An indie game maker exports level maps as PNG files into a project folder. None of them are online, and he wants a small command-line script that tells him what a given map shows.

For a file on disk, Claude API vision takes the bytes inside the request as base64 text. With the TypeScript SDK, he reads and encodes the file, then sends an image block with a base64 source followed by the question:

```typescript
import fs from "fs";

const imageData = fs.readFileSync("image.png").toString("base64");

const response = await client.messages.create({
  model: "claude-opus-5-6",
  max_tokens: 16000,
  messages: [
    {
      role: "user",
      content: [
        {
          type: "image",
          source: { type: "base64", media_type: "image/png", data: imageData },
        },
        { type: "text", text: "What's in this image?" },
      ],
    },
  ],
});
```

The bare path is read relative to the current working directory. In an ES module he avoids `__dirname`, which is undefined there and throws a `ReferenceError` at runtime; a script-relative path is derived from `import.meta.url`.